A founder whose startup uses Anthropic's services commercially was building a timeline of her vendors' policy wording. She wanted to know when Anthropic refreshed its description of handling personal data for business customers, and when speaking to Claude instead of typing was reflected in the text.

Both changes came in the Privacy Policy update effective December 17, 2024. Anthropic updated the wording to give more relevant examples of the instances in which it acts as a data processor, meaning when it processes personal data on behalf of its commercial users. In the same update, Anthropic revised the wording to better reflect the variety of interaction methods available with Claude, and it named dictation as an example. Her timeline can put both items under that one date.